**`patch` on the session handle in cma-dispatcher**

The `patch` verb on the session handle lets Anthropic's `cma-dispatcher` write the `anthropic.com/last-active` annotation. The session handle is the Kubernetes object that stands for a CMA session: the SandboxClaim on the claim path (`-claim-mode sandbox_claim`) and the Sandbox on the direct path (`-claim-mode direct`). With `-retention-days N`, a suspended claim whose annotation is older than N days is deleted during the dispatcher's sweep.